**When Claude Code stops asking the server to review auto mode actions**

A Claude Code session in auto mode may not request the server's review of its actions because of how two variables are configured. The combination matters before February 16, 2027, and it has exceptions, which are covered with the instructions for disabling pre-release capabilities. One half is that `CLAUDE_CODE_AUTO_MODE_SERVER` has no value. The other half, which switches off the request for server-side classifier review, is this setting:

```bash
CLAUDE_CODE_DISABLE_EXPERIMENTAL_BETAS=1
```